# Questions and answers: `configuration()` and `rbac_group_default()` for Claude Code managed settings

**Where do Claude Code managed settings start in the Anthropic Rust SDK?**
They start at the beta path `client.beta().organization().claude_code().managed_settings()`. From there, three sub-resources branch off: `configuration()`, `rbac_groups()` and `rbac_group_default()`. RBAC means role-based access control. All of their endpoints share the prefix `/v1/organizations/claude_code/managed_settings/`.

**What do `configuration()` and `rbac_group_default()` have in common?**
Each has two methods, `retrieve` and `update`, on one fixed path with no ID in it. Reading uses `GET` and writing uses `POST`.

**How is the configuration read and changed?**
`retrieve(ConfigurationRetrieveParams)` and `update(ConfigurationUpdateParams)` both target `/v1/organizations/claude_code/managed_settings/configuration`. The type returned in either case is `BetaClaudeCodeManagedSettingsConfiguration`.

**How is the RBAC group default read and changed?**

```rust
// params: RbacGroupDefaultUpdateParams
let updated = client.beta().organization().claude_code().managed_settings()
    .rbac_group_default().update(params).await;
```

That call posts to `/v1/organizations/claude_code/managed_settings/rbac_group_default`. The matching read is `retrieve(RbacGroupDefaultRetrieveParams)` on the same path, and both return `BetaClaudeCodeRbacGroupDefaultManagedSettings`.

**Is the default reached through `rbac_groups()`?**
It has its own sub-resource. `rbac_group_default()` sits beside `rbac_groups()` under `managed_settings()`, with its own path, params structs and return type. The path segment is the singular `rbac_group_default`.

**Can either one be listed or deleted?**
Neither `configuration()` nor `rbac_group_default()` has a `list` or `delete` method.